Legacy zero data retention (Legacy ZDR) is an Anthropic arrangement under which customer prompts and responses are not stored at rest after the API response is returned, except where needed to comply with law or combat misuse. On the Claude API it applies to two endpoints, the Messages API and the Token Counting API, and only for features that Anthropic's feature eligibility table lists as eligible. A feature marked "No" in that table stays uncovered even though it uses `/v1/messages`. Code execution is one such feature.